Submissions to a film festival are tagged by genre with the Claude API, through a small proxy that a volunteer wrote to count calls. The proxy copies `X-Api-Key` onto the forwarded request and ignores other credential headers. Before upgrading the SDK, the maintainer asks what could break.

Authentication could. SDK and `ant` command-line releases that send API version `2026-10-21` by default put the API key in a different header:

```
Authorization: Bearer <key>
```

Microsoft Foundry clients are the exception and do not do this. For the others, a proxy or gateway that reads only `X-Api-Key` finds nothing there, and calls end in 401 `authentication_error` although the key is valid. Retrying does not help, since a 401 is not retryable. The fix is on the proxy: change it to read `Authorization`, and do so before rolling out the upgrade.